**I heard batch requests can generate much longer outputs than normal calls. Can I get that on Claude Fable 5.1?**

The longer limit exists, but Claude Fable 5.1 isn't on the list of models that support it. On the Message Batches API, sending the beta header `output-300k-2026-03-24` allows up to 300k output tokens for these models: Claude Opus 5.5, Claude Opus 5, Claude Sonnet 5.5, Claude Sonnet 5, Claude Haiku 5.5, Claude Opus 4.8, Claude Opus 4.7, Claude Opus 4.6 and Claude Sonnet 4.6. You need all three pieces together: a batch request, the beta header and a listed model. The stated max output for Claude Fable 5.1 is 128K tokens, which is its synchronous Messages API limit.